Every Friday, Amara copies findings from a notebook cell into her team's issue tracker, one ticket at a time. The findings come from a vulnerability detection agent built in Python on the Claude Agent SDK, whose last step is a toolless `query()` call that converts triaged bugs into JSON.

That output can travel automatically. The Claude Cookbook tutorial of April 22, 2026 suggested three moves, in order. First, validate the report step's JSON with `jsonschema`; for production, the tutorial advised retrying when validation fails. Second, map the findings to SARIF or to the tracker's own ticket schema. Third, POST the result.

The tutorial's schema makes the mapping predictable. Each item in `findings` requires `id`, `category`, `severity`, `file`, `description` and `recommendation`. `severity` is one of `critical`, `high`, `medium` or `low`, and the other five fields may be null, so Amara's mapping has to handle null values.